**Will disabling LocalDNS on a live AKS pool wipe my Claude Managed Agents sessions' work?**

Updating an existing pool reimages its nodes, which stops running commands but keeps `/workspace` files.

LocalDNS is a DNS proxy on each node, and AKS might enable it automatically. In the `closed` and `gateway` egress modes of self-hosted Claude Managed Agents, a sandbox that can reach it doesn't start. Turn it off in every pool that can run sandboxes or the egress gateway.

Save Microsoft's LocalDNS configuration template as `localdns.json`, set its top-level `mode` to `Disabled`, and update the pool:

```bash
az aks nodepool update --resource-group my-group --cluster-name my-cluster --name mypool \
  --localdns-config ./localdns.json
```

For a new pool, pass the same `--localdns-config ./localdns.json` flag to `az aks nodepool add`.